**Q: I'm new to this. When the Bio-Research plugin helps plan an experiment that decides whether a project continues, what has to be written down?**

That is Phase 6, Go/No-Go Experiment Design, of the risk assessment skill in Anthropic's Bio-Research plugin. A go/no-go experiment is a test whose result tells you to continue, pivot or stop. The skill tells Claude to help design one for each of the top 3 highest-risk assumptions, specifying six items:

1. **The Question:** exactly what is being tested.
2. **The Experiment:** the most direct test possible, even if crude.
3. **Success Criteria:** the result that means "go".
4. **Failure Response:** the result that means "pivot" or "stop".
5. **Timeline:** how soon it can be run.
6. **Resources:** what is needed.